`high`, `medium` and `low` are the three effort levels beneath `xhigh` on Claude Opus 4.8. The effort parameter tunes intelligence against token spend, and each level marks a different compromise:

- `high` balances token usage and intelligence.
- `medium` reduces token usage while giving up some intelligence, which suits cost-sensitive use cases.
- `low` should be reserved for short, scoped tasks and for latency-sensitive workloads that are not intelligence-sensitive.